Getting a single answer from Claude when a tool is involved means sending two HTTP requests, with your code constructing the later one from what the earlier one returned. This follows from how the Messages API works: each request submits a conversation and gets back only Claude's next message, which may be a tool call instead of the finished reply.